The pre-parsing checklist in Anthropic's instrument-data-to-allotrope skill (bio-research plugin) tells Claude to always take four steps before writing a custom parser:

1. Check whether the allotropy library supports the instrument, and use the native parser if one is available.
2. Find a reference Allotrope Simple Model (ASM) file, either in `references/examples/` or by asking the user.
3. Review the instrument-specific guide in `references/instrument_guides/`.
4. Validate against the reference by running the command below.

```bash
validate_asm.py --reference <file>
```